Some research questions begin with a disease and ask which drugs exist for it, both approved ones and clinical candidates. Claude can answer by searching the ChEMBL database on therapeutic indication, expressed in MeSH disease terminology, and the results show development phase, approval dates, and safety warnings for the drugs found. The tool behind this indication-based lookup is `drug_search`, part of the ChEMBL connector.